Add RBAC Group Member, a beta Claude API endpoint for Claude Enterprise organizations only, can be called with curl to add a User to an RBAC Group:

```bash
curl https://api.anthropic.com/v1/organizations/rbac_groups/$RBAC_GROUP_ID/members \
    -H 'Content-Type: application/json' \
    -H 'anthropic-version: 2026-10-21' \
    -H "Authorization: Bearer $ANTHROPIC_API_KEY" \
    -d '{
          "user_id": "user_01WxYzAbCdEfGhJkMnPqRsTu"
        }'
```

The shell variable `$RBAC_GROUP_ID` supplies the group's ID and `$ANTHROPIC_API_KEY` supplies the API key. The JSON body names the User. A group provisioned by an identity provider (source type `"scim"`) cannot be modified this way.